Of the three hops that data makes when a Claude Enterprise member uses a tunneled Model Context Protocol (MCP) server, the middle one gets the tunnel's encryption. The first (member's app to Anthropic) and the last (your proxy to the MCP server) don't. The middle hop carries MCP requests and their credentials from Anthropic to the proxy in your network's tunnel stack, and what encrypts it is the MCP tunnel's TLS session.